# Worked example: building a multi-file Agent Skill for Claude Code

Priya wants a skill that turns her team's weekly CSV exports into a standard report.

**Naming.** She creates a directory called `weekly-report` and gives the skill the same `name`, because the two should match. The value meets the rules: only lowercase letters, numbers and hyphens, within the 64-character maximum.

**Describing.** Her first draft, "Helps with reports", is too vague to tell Claude anything useful. She rewrites it to say what the skill does and when Claude should use it. In testing, her request to "do the Friday summary" fails to trigger the skill, so she adds that phrase as a keyword, since Claude judges relevance from the description's language.

```yaml
---
name: weekly-report
description: Converts weekly CSV exports into the team's standard report. Use when asked for the weekly report or the Friday summary.
---
```

**Arranging files.** She follows the layout suggested by the agent skills open standard, with executable code in `scripts/`, additional documentation in `references/`, and images, templates or other data files in `assets/`.

```text
weekly-report/
  SKILL.md
  scripts/clean-csv.py
  references/column-definitions.md
  assets/report-template.md
```

**Choosing a script.** Cleaning the CSV is a data transformation that must come out consistently, which is one of the jobs scripts suit well. The others are environment validation and operations more reliable as tested code than as generated code.

**Keeping SKILL.md small.** The essential steps stay in SKILL.md, well under the 500-line rule of thumb. The column definitions live in their own file, linked with an instruction about when to load it:

```markdown
Read [column definitions](references/column-definitions.md)
only when someone asks what a column means.
```

This arrangement is called progressive disclosure: Claude reads the detailed file only when a request needs it.